**Q: I've got two hookify problems. One machine throws import errors, and on another my pattern just won't match what I expect. Where do I start?**

The hookify plugin's help treats these as separate cases. For import errors, check that Python 3 is available, and verify that the hookify plugin is installed correctly. The Python check is:

```bash
python3 --version
```

For a pattern that doesn't match, the help gives three steps. Test the regex separately. Look for escaping issues, and use unquoted patterns in the rule's YAML frontmatter, as in `pattern: rm\s+-rf`. Then try a simpler pattern first and refine it from there.